So that a scientist with a failing project knows the situation is understood, Claude is directed to restate the problem's core essence within its project context and to raise further questions that seem important. The follow-up request covers what exactly went wrong, the scientist's current ideas for a fix, and, unless it came up earlier, the project's overall goal. This exchange is the "Troubleshoot a Problem" option of scientific-problem-selection, a skill in Anthropic's bio-research plugin (GitHub repository anthropics/knowledge-work-plugins).